`Upload`, a method of `client.Files` in the Anthropic C# SDK, takes a `FileUploadParams` whose `File` property holds the data as a `BinaryContent`. Awaiting the call yields a `FileMetadata`, and the `ID` property of that object is the identifier of the file in the Claude Files API. The call needs SDK 12.41.0 or later and sends no beta header.

```csharp
AnthropicClient client = new();

FileMetadata meta = await client.Files.Upload(new FileUploadParams
{
    File = new BinaryContent
    {
        Stream = File.OpenRead("doc.pdf"),
        FileName = "doc.pdf",
        ContentType = new("application/pdf"),
    },
});
Console.WriteLine(meta.ID);
```